"Do I have to match the capitalization to get rid of it?" asks a developer working on a museum audio-guide script writer. A shared module adds a header named `X-Exhibit-Ref` to requests sent to the Claude API, and one batch job must send its requests without that header. The job's author remembers the name only as `x-exhibit-ref` and is about to dig through the module for the exact spelling.

With the `anthropic` Python SDK 1.x that search is unnecessary. The SDK's `omit`, which removes a header, matches the name case-insensitively, so omitting `x-exhibit-ref` also removes a header that was added as `X-Exhibit-Ref` or `X-EXHIBIT-REF`. Removal follows the same rule that 1.x applies when merging `default_headers`, `extra_headers`, `with_options(default_headers=...)` and `ANTHROPIC_CUSTOM_HEADERS`: names that differ only in casing count as the same header.